`get_listing` is the tool that fetches a listing's full record for the merchant agent in Anthropic's anthropics/commerce-agents repository. The catalog-listings skill tells Claude to call it before proposing any edit to a listing. The reason the skill gives is that the attributes, description and review snippets an edit rests on are in the record, "not in a search row", meaning the entry a catalog search returns for that listing.